**Q: Can Claude help find people to interview for customer discovery?**

According to Anthropic's guide "The Founder's Playbook: Building an AI-Native Startup," Claude Cowork can. Cowork is the Claude product for research, analysis and finished documents built from your files and systems. It starts from your interview target profile, which describes the people you want to reach by job title, company type and seniority level. From that profile, the guide says, Cowork researches and compiles a structured list of prospects enriched with LinkedIn profiles and verified contact information. It then drafts personalized outreach emails at scale, tailoring each one to the individual's role and context.